A 400 error on a Claude Sonnet 5.5 request sent at `xhigh` or `max` effort can come from trying to turn off up-front thinking. At those two top effort levels, the Claude API offers no way to disable it. The no-up-front-thinking setting is valid only when effort is `high` or lower, so either reduce the effort or drop the setting, which is `thinking: {"type": "between_tools"}`.